A documentation generator in Python lets Claude save Markdown pages through a file-writing tool with `path` and `contents` fields. The developer validates each input against the tool's `input_schema` and considers the job done. A value such as `../../deploy.sh` passes that check, because it is a string.

Schema validation is not path validation. With tool use on the Claude API, the `path` comes from the model and counts as untrusted output. It must be confined to a project root before anything is written:

```python
from pathlib import Path

ROOT = Path.cwd().resolve()

def safe_target(path):
    target = (ROOT / path).resolve()
    if not target.is_relative_to(ROOT):
        raise PermissionError("path is outside the project root")
    return target
```

Both checks are needed when the tool sets `"eager_input_streaming": True`. The server no longer validates input in that mode, so the application validates the parsed object and then confines the path.